**The bill went down, and nobody knows whether quality did too**

A team at a property management company shortened the prompts for its maintenance-ticket agent on the Claude API. Monthly spend dropped, but Luis, who owns the service, cannot say whether tickets still reach the right contractor. His only dashboard shows dollars.

Luis needs an eval, meaning a fixed set of test tasks with known answers, that tracks two numbers: pass rate and cost per task. The Claude Cookbook guide "Cost Optimization on the Claude API" (August 9, 2026) says to build it before optimizing. Pass rate is the share of tasks answered correctly, and it sets a quality bar so that lowering cost per task does not quietly degrade the agent. Luis should run the original configuration through the eval, record both numbers, and accept a change only when cost falls while pass rate holds. Outputs are nondeterministic, so he should run many trials.